Claude is named in Anthropic's guide "How to integrate APIs seamlessly" (October 27, 2025) as an AI tool that can analyze API specifications to help with rate limits. According to the guide, tools like Claude suggest appropriate backoff strategies (how a client waits before retrying), request queuing patterns and circuit breaker implementations (logic that stops calls to a failing service). The suggestions are based on the requirements of the specific API being integrated.